**I keep wondering about bots phoning bots. Has anyone at Rocket Money talked about what it looks like when their AI calls a company and another AI picks up?**

Yes. In a Q&A with Anthropic, Aaron Dignan, Rocket Money's VP of Product & AI, predicted that "a genuinely interesting game theory" is coming. His example was an insurance company whose bot answers the phone while Rocket Money's agent is the one calling, which led him to ask what the most elegant way to solve that would be. The question put to him concerned Rowan, the company's Claude-based financial assistant, meeting other companies' agents. Dignan said he looks forward to seeing how Rocket Money applies pressure to the system and how the system reacts for the benefit of consumers.